Sample size figures written into a protocol by Anthropic's clinical-trial-protocol skill have to be the actual values stored in the calculation JSON file, `waypoints/02_sample_size_calculation.json`. Before finalizing, Claude also verifies that the calculation finished successfully or, failing that, that the fallback was applied together with a disclaimer. Both conditions are among the quality checks for Step 4, the operations and statistics subskill, in the anthropics/life-sciences repository.